**We run agents through more than one cloud. Can the usage stats in the TypeScript Agent SDK tell me which backend actually served a model?**

Yes. `ModelUsage`, the per-model usage type returned in result messages, has an optional `provider` string that names the API backend that served the model. Examples of its values are `firstParty`, `bedrock`, `vertex`, `foundry`, `anthropicAws`, `mantle` and `gateway`. The field is typed as a plain string and those seven are examples, so avoid code that fails on any other value.

You need Claude Code v2.1.218 or later for `provider`. The SDK's version tracks the Claude Code version it bundles, so the matching SDK release is the one with patch number 218 or higher.